**We add a standard expire-after-90-days lifecycle rule to every S3 bucket. OK to put it on the one I'm building myself for Enterprise Frontier Safeguards?**

Leave it off this bucket. When you build customer-owned storage for Enterprise Frontier Safeguards (beta) with your own tooling, copy three things from the CloudFormation template offered in the Claude Console's **Connect storage** dialog: the lifecycle rules, the S3 Inventory configurations, and the bucket policy. No lifecycle rule beyond the template's should be added.

The dialog's **Test setup** check catches lifecycle problems in both directions. It fails when one of the template's required rules is absent, and it fails when the bucket has an additional rule that expires objects, which describes your 90-day rule.